Adding up revenue from accounting software, payment processors and storefronts double-counts it, at times by more than double. The remedy is to name one system as the revenue figure for each report. A connected QuickBooks takes that role, leaving processors and storefronts to contribute nothing beyond channel and product splits. Anthropic's Small Business plugin gives Claude this rule in its growth-pulse skill, along with the instruction to state which system was picked.